**`cost_type` and `token_type`: side effects on the response**

`cost_type` and `token_type` break spend into finer rows on `GET /v1/organizations/analytics/cost`, an endpoint of Claude Platform's beta Usage and Cost Analytics API. Listing either one in `group_by[]` changes the response in two further ways. The `requests` field of the `cost` object is `null` for all rows. In addition, `limit`, which sets the page size, doesn't apply to these dimensions, so one page may contain more rows than the number requested.